**Worked example: Claude Code rejects a developer's SSO login**

Priya's company is on a Claude Enterprise plan and provisions seats from Google Workspace through SCIM. Her primary email is `priya.shah@example.com`, and she has the alias `priya@example.com`. When she authenticates in the Claude Code CLI, it shows an email mismatch error and will not connect her to the organization. A related symptom of the same problem is the message "Check which account you're signed in to", where the single sign-on (SSO) callback shows a different email than the one typed at login.

The admin knows that Claude matches an SSO login to a provisioned seat by email and requires the strings to be identical. In the Google Admin console, under SAML → Service provider details, the admin finds Name ID set to an alias. Name ID decides which email is sent at login, and it is separate from the SAML attribute mapping section, so a correct attribute mapping did not rule it out.

The admin aligns all three places and saves:

- Name ID: Basic Information → Primary email
- SAML email attribute: Basic Information → Primary email
- Apps → Web and mobile apps → [Claude app] → Auto-provisioning → Attribute mapping: email mapped to `primaryEmail`

After a full re-sync, which any mapping change requires, Priya logs in again:

```bash
claude auth login --sso
```

She confirms that the email matches her provisioned seat. Had she belonged to a Console organization that uses SCIM, the command would have been:

```bash
claude auth login --console --sso
```

A Team plan could not produce this scenario, because Team plans have no SCIM provisioning.